**Can I act on what /review-contract tells me without running it past a lawyer?**

The skill says not to. In Anthropic's Legal Productivity Plugin, /review-contract instructs Claude to always remind the user that the analysis "should be reviewed by qualified legal counsel before being relied upon for legal decisions." The word used is "always", and no condition is attached about contract size or risk level. The opening of the skill makes the same point, telling Claude that it assists with legal workflows but does not provide legal advice. The plugin's README adds a disclaimer that licensed attorneys should review AI-generated analysis before anyone relies on it for legal decisions.